A platform engineer at a retailer has dozens of Slack channels where staff keep rewriting Claude's guidance. He began locking them one at a time, but he still wants each store's designated lead to be able to make changes.

One higher-level setting in Claude Tag does the locking. Setting **Channel member edits** to **Block** on a workspace's page, or on the **Slack** page that covers every connected workspace, locks channel instructions across every channel beneath it. The setting is under **Channels** on the page's **Advanced** tab.

The leads fit the channel manager role. With **Block** set, a channel manager can still edit instructions, change the default model, and change **How Claude participates** from the **Configure** page in a channel assigned to them.